`CLAUDE_CODE_SYNC_SKILLS_INSTALL_TIMEOUT_MS` is a Claude Code environment variable that sets a timeout in milliseconds, 30000 by default. It governs the skills resync that runs mid-session when an app built on the Agent SDK reloads skills. If the timeout is exceeded, the reload continues with whichever skills have arrived, and the remaining downloads finish in the background.

```bash
export CLAUDE_CODE_SYNC_SKILLS_INSTALL_TIMEOUT_MS=60000
```